A developer loads a data warehouse with a month of session records. Partway through the listing, a 503 mentions "retention overrides", so he parks the page token and resumes two days later. The call succeeds, which makes the approach look safe.

It can drop sessions. On the Claude Compliance API's list endpoint for local sessions (sessions run on users' machines), a page token older than 24 hours is still accepted, but it is re-evaluated against the current retention boundary, so a parked walk can skip entries.

The error itself means a retention or data-handling setting could not be evaluated yet, and two responses work. He can retry later by starting the listing over without the `page` parameter. Alternatively, he can narrow the `created_at` window until the request succeeds, note the range left out, and export that range separately on a later run.